**When the built-in Agent SDK tools aren't enough**

If your agent has to reach a database, a browser or an API, the Claude Agent SDK connects that external service through an MCP server. If it needs a tool that you define yourself, you write a custom tool handler. A reusable workflow kept as a project skill is loaded by way of setting sources. These three routes cover extension beyond the tools that come with the SDK.